**`kubectl apply` and Argo CD in tunnel repair instructions**

`kubectl apply`, with or without Kustomize, is a way to deploy a Claude Enterprise MCP tunnel, and so is Argo CD. Both fall back to the Helm repair instructions whenever a step offers nothing specific to them. `kubectl apply` has one more consequence: it requires the certificate option of using your own server certificate. Setup does not run under that option, so there is no setup to rerun on such an install.